Two developers on a small team disagree. One thinks the administrator version of a Zoom permission for managing recorded sales conversations must unlock extra endpoints; the other thinks the endpoint lists match. The classic OAuth scope reference in the Zoom plugin for Claude (`classic-scopes.md` in anthropics/knowledge-work-plugins) settles it in favour of the second developer.

A scope is a named permission tied to a set of APIs. In the Zoom IQ group, `iq_conversation:write` and its admin variant `iq_conversation:write:admin` list the same APIs, only in a different order. What differs is the description: the first reads "Manage your conversations information", and the admin one reads "Manage all conversations information". So when they compare the two, they should look at "your" versus "all" rather than hunt for an endpoint that only one of them has.